**Setup errored out halfway through my tunnel domain fix. What now?**

Correct the setup error, then repeat whatever ran setup. This applies to a Claude Enterprise MCP tunnel whose server certificate the setup component issues, while you deploy a corrected domain or ID.

- **Helm without Argo CD:** repeat the `helm upgrade` command with `--set setup.force=true`.
- **Argo CD:** repeat the full sync, with no `setup.force`.
- **Docker Compose:** repeat the setup command that you used, either `docker compose run --rm -T setup` or the form that passes a setup token in `API_TOKEN`.

On Helm, remember that the stored domain is already removed at this point, so new pods can't start until setup passes. The wait for the rollout and the pod restart come after a passing run.